**Putting an intent classifier in front of my Claude support bot seems like a free win. Any catch?**

There is one: latency. A separate intent classifier routes the initial customer query through a decision tree to a specialized conversation that has its own tools and system prompt. Doing so requires an additional call to Claude, and that extra call can increase latency. The approach is worth considering when your chatbot handles incredibly varied tasks. It is also a further layer in your application architecture, so look at the lighter options first. Those options are improving your prompts through prompt engineering, and adding more tools to the prompt, including prompt chains, to see whether they deliver the functionality you need.